A catering platform's engineer assumes the quality bar for a banquet prep plan is a setting chosen when the agent session opens, like its title. She cannot find such an argument.

In Claude Managed Agents (beta), a goal with grading criteria is called an outcome, and it is not a field on `sessions.create()`. It travels as an event. The two-call approach in Python creates an ordinary session first, then delivers a `user.define_outcome` event to it:

```python
session = client.beta.sessions.create(
    agent=AGENT_ID,
    environment_id=ENVIRONMENT_ID,
    title="Banquet prep plan",
)

client.beta.sessions.events.send(
    session_id=session.id,
    events=[{
        "type": "user.define_outcome",
        "description": "Build a prep plan for a 200-guest banquet",
        "rubric": {"type": "text", "content": RUBRIC_MD},
    }],
)
```

The agent starts working when the event arrives, so she sends no extra `user.message`. The same event can instead go in the session's `initial_events` array to make it one call.